**SEP-2207: effects of not following the guidance**

SEP-2207, created 2026-02-04, gives Model Context Protocol (MCP) implementations guidance on requesting and issuing refresh tokens, including use of the `offline_access` scope. According to the proposal, an implementation that doesn't follow the guidance remains functional. It may, however, behave suboptimally in one of two ways: refresh tokens go missing, or tokens are issued unnecessarily.